Dmitri is writing a helper for the Anthropic Python SDK and has two authentication questions. If a user passes a value in code while the same setting also exists in their shell, which should win? And how should his helper attach a bearer token to its requests?

The CLAUDE.md contributor guide in anthropics/anthropic-sdk-python settles both.

On the first, an explicit constructor argument beats an environment variable. The code reads the variable only when the argument is `None`, so a value that the user passed explicitly is always the one in effect.

On the second, a helper that authenticates with a bearer token uses a scoped sub-client obtained from `_copy_client_with_bearer_auth`. It does not add the token through per-call `extra_headers`. Dmitri's helper should get the sub-client from that function and make its authenticated requests through it.